**The `tool_result` block**

A `tool_result` block returns a tool's output to Claude through the Claude API. It goes in a `user` message, and its `tool_use_id` matches the `id` of the `tool_use` block in which Claude requested the call. The Claude Cookbook calculator recipe (April 3, 2024; Python SDK; model set to `claude-opus-4-1`) builds it as follows:

```python
{
    "type": "tool_result",
    "tool_use_id": tool_use.id,
    "content": tool_result,
}
```

After receiving it, Claude replied with a single text block: "So 15910385 divided by 193053 equals 82.41459599177428."